**Logging why a Zoom meeting ended or failed**

When a meeting ends or fails, the Zoom plugin's Windows Meeting SDK example prints a number next to the status. For an ended meeting (`MEETING_STATUS_ENDED`) the log line labels it "Reason", while for a failed one (`MEETING_STATUS_FAILED`) the label is "Error". Both lines print the same argument, `iResult`, which arrives through `onMeetingStatusChanged(MeetingStatus status, int iResult)`. The example belongs to the partner-built plugin in `anthropics/knowledge-work-plugins`.

```cpp
        case MEETING_STATUS_FAILED:
            std::cout << "[MEETING] Status: FAILED (Error: " << iResult << ")" << std::endl;
            break;
```